A new hand-written public name in the Anthropic SDK for Java spells an initialism as an ordinary word, as in `ApiKey`, `AwsClient` and `UserId`, while a product name that is not an initialism retains its own capitals, as in `GitLab`. This holds for PascalCase and camelCase, and for parameters and options too. Names that override or implement an existing one, or repeat the same option from another client, are exempt. For any other miscased word, the repository's REVIEW.md has reviewers file an Important finding.